The volunteer secretary of a neighborhood association keeps losing track of who came and went during monthly online meetings. Her nephew offers to build a live roster that runs inside Zoom.

He uses `onParticipantChange`, the Zoom Apps SDK event that fires when participants join or leave, documented in the zoom-apps-sdk skill of the partner-built Zoom plugin. The event provides two fields. `action` is either `'join'` or `'leave'`, and `participants` is an array of objects, each with `participantId`, `screenName` and `role`. Together they say who changed and in which direction, which is what a roster needs.

```javascript
zoomSdk.addEventListener('onParticipantChange', (event) => {
  const { participants, action } = event;
  // action: 'join' | 'leave'
  // participants: [{ participantId, screenName, role }]
});
```

For the listener to be valid, `'onParticipantChange'` must be in the `capabilities` array, and registration must follow a successful `zoomSdk.config()` call.